At a print shop, a Ruby assistant checks order status through a tool server. When a lookup fails, the developer's code passes the failure text to Claude exactly like a normal answer, with nothing marking it as a failure or tying it to the request.

The Ruby Model Context Protocol (MCP) client tutorial returns each tool's output to Claude as a `tool_result` block with four keys:

```ruby
is_error = result.dig("result", "isError") == true

{ type: "tool_result", tool_use_id: tool_use.id, content: result_text, is_error: is_error }
```

`result` is what `call_tool` in the Ruby `mcp` gem returned. `tool_use_id` repeats the `id` of Claude's tool request, `content` holds `result_text`, the text extracted from the MCP result, and `is_error` carries the MCP result's `isError` flag. The developer builds one such hash per tool call, whether it succeeded or failed.